**Time to first token has been creeping up ever since fallbacks kicked in on our thread. When do the small requests come back?**

They come back after a response from the model you requested. On the Claude API, turns written by a fallback model under server-side fallback are never stored in a message thread (beta). While the fallback keeps answering, the SDK thread helper sends the entire conversation in a new create request on every turn. Sticky routing can prolong this: for about an hour it might send such create requests straight to the fallback model, and each answered one restarts the hour.

To stop waiting, start a new thread from `thread.params` with `model` set to the one in the `fallback_message` entry, without `fallbacks`, and with parameters that model accepts. The API stores that thread at once.